**High freedom in skill-creator**

High freedom is the loosest of the three levels of specificity described by the skill-creator skill in Anthropic's financial-services repository, the others being medium and low freedom. It takes the form of text-based instructions. The guide recommends it in three situations: when multiple approaches are valid, when decisions depend on context, or when heuristics guide the approach.